Before putting an agent on a cron schedule in the Claude Managed Agents beta, work out which of its tool calls can stop and wait for approval, since an unattended run will not continue past an unanswered one. Start with MCP tools: left at their default, they ask for approval, and that default is named `always_ask`. The second group is easier to miss. A call can also pause when no determination is reached about it, which happens under the setting `auto`. Both kinds need an automated responder because the run fires with no client connected.